**Cloud scheduled tasks: captured by the Compliance API or not?**

The product decides it.

- **Cowork:** Each run appears as a remote session, the Compliance API's term for a session in the cloud. It has the same owner as the task, and its `scheduled_task_id` field identifies the task whose run started it.
- **Claude Code:** Every run of a cloud scheduled task is a Claude Code cloud session, so the session endpoints usually don't return it. They can return a run that belongs to a project in the new projects experience, where the `project_ids[]` filter is relevant. Coverage of the new projects experience is in beta.

A report built on the session endpoints will therefore show Cowork runs but miss most Claude Code runs.